# Building a tool that saves a Claude API file to disk (Java)

Suppose Claude should be able to ask a Java program to fetch a file by its ID. With the Anthropic Java SDK, the tool is a class, registered through `addTool(SaveStoredFile.class)` on the builder of the beta `MessageCreateParams`. The SDK generates the tool's JSON schema from the class.

```java
@JsonTypeName("fetch_file")
@JsonClassDescription("Save a stored file locally. Use when the user asks for a copy.")
static class SaveStoredFile {

    @JsonProperty
    @JsonPropertyDescription("The file ID, e.g. file_abc123")
    private String fileId;

    public void execute(AnthropicClient client, String path) {
        try (HttpResponse response = client.files().download(fileId)) {
            Files.copy(response.body(), Paths.get(path),
                StandardCopyOption.REPLACE_EXISTING);
        } catch (Exception e) {
            throw new RuntimeException(e);
        }
    }
}
```

**The class annotations.** Without `@JsonTypeName`, the tool would be named `save_stored_file`, the simple class name in snake case. The annotation sets `fetch_file` in its place. `@JsonClassDescription` states when and how the tool should be used.

**The parameter.** Because `fileId` is not `public`, `@JsonProperty` is what includes it in the schema. The text explaining the parameter comes from a separate annotation, `@JsonPropertyDescription`.

**The download.** `client.files().download(...)` accepts a file ID and returns an `HttpResponse` from `com.anthropic.core.http`. The SDK uses this binary type for API responses that aren't necessarily parsed as JSON. The content is available from `response.body()`, read within a try-with-resources block. `Files.copy` writes it to the path, replacing any existing file. For a different destination, `response.body().transferTo(outputStream)` sends it to any `OutputStream`.